**Questions and answers about the WeWeb plugin's design and backend tools**

*What is the WeWeb plugin, and where is it listed?*
It is a plugin for building WeWeb projects using Claude, and its page in the Claude marketplace is claude.com/marketplace/plugins/weweb.

*How much of WeWeb's editor does it reach?*
By the listing's own account, WeWeb MCP, the name it gives to the connection, opens all the features of WeWeb's no-code editor to use through Claude. The listing follows that claim with the names of its tools, the actions that Claude can take through the plugin.

*Which tools mention the design system?*
Two of them do: `createDesignSystemClass` and `createDesignSystemTokens`. A separate tool, `createClass`, creates a class without naming the design system.

*Is there anything for themes or icons?*
The theme tool is `changeDefaultTheme`. Icons have two tools, `activateIconSet` and `checkIconNames`. Together with the class and token tools, these make up six listed tools for styling and design.

*How many tools create backend workflows?*
Four are listed, and every one of their names ends in "BackendWorkflow". An API backend workflow corresponds to `createApiBackendWorkflow`, and an event trigger backend workflow to `createEventTriggerBackendWorkflow`. The internal kind has `createInternalBackendWorkflow`, and the middleware kind has `createMiddlewareBackendWorkflow`.

*Do the design and backend tools share a naming style?*
Only in part. Each of the four backend workflow tools starts with "create", but the six styling tools use four different verbs: create, change, activate and check.